Anthropic access tokens issued to Azure managed identity workloads are short-lived, so a long-running service needs new ones as it keeps calling the Claude API. Each one comes from trading a Microsoft Entra token at `POST /v1/oauth/token`. The service's own code only has to know how to get the Entra token: an Anthropic SDK performs the trade and runs the refresh loop. In SDKs where the option takes a token provider, every refresh triggers another call to that provider. The Python SDK names the option `identity_token_provider`, and the mechanism as a whole is Workload Identity Federation.